**Q: New to Ruby here. Can I go through a streamed response from the Anthropic SDK with an ordinary for loop, and since when?**

Yes, since version 0.1.0-alpha.1 of the Anthropic Ruby SDK (anthropic-sdk-ruby), released on 2025-04-08. That release added `for item in stream` style iteration on the SDK's `Stream` objects:

```ruby
for item in stream
  p item
end
```

Here `stream` is a `Stream` object, and the loop body runs once for each item. This addition was listed as a breaking change in that release. The same version also fixed Ruby's `to_enum` and `enum_for` built-ins, which produce enumerators, for the SDK's pagination classes.